The Candid connector, in beta for paid Claude plan users, has its most comprehensive coverage for US organizations. It is particularly strong for IRS-registered 501(c)(3) organizations and US grantmaking foundations. If Claude cannot find a specific organization, the user can try searching by EIN (Employer Identification Number), trying alternate names or acronyms, or broadening the search terms.